**Q: Exact values to switch off the work poller's automatic stop, per language? Self-hosted Claude Managed Agents.**

Each SDK has its own spelling:

| SDK | Option | Value |
| --- | --- | --- |
| Python | `auto_stop` | `False` |
| TypeScript | `autoStop` | `false` |
| Go | `AutoStop` | `param.NewOpt(false)` |

The option is on by default, which makes the poller post a stop signal for each work item after your loop body finishes with it. Turn it off when the loop passes items to the `EnvironmentWorker` method `handle_item()` (`handleItem()` in TypeScript, `HandleItem()` in Go), since that method posts the stop on its own. Also turn it off when the loop launches a sandbox and moves on. Managed Agents is a beta feature with the header `managed-agents-2026-04-01`.